Summarizing cases, drafting updates, creating campaigns, asking about pipeline, and reasoning across accounts, opportunities and more are the tasks that a Claude marketplace listing attributes to knowledge workers. All of them, the listing says, rest on real Salesforce data, and the product it describes for them is the Salesforce MCP Server, offered as the Salesforce connector for Claude.